Tomás, a data engineer, inherited a Claude Code plugin whose helper programs are a mix of shell, Python and JavaScript. Each kind needs a different runtime and its own dependencies, and he keeps losing track of which file needs what.

For this situation, the plugin-structure skill in the plugin-dev plugin of anthropics/claude-plugins-official describes language-based organization: the files under `scripts/` are grouped by programming language, one subdirectory per language. The skill recommends it for multi-language scripts, different runtime requirements and language-specific dependencies. All three conditions apply to Tomás's plugin.

```
scripts/
├── bash/
│   ├── build.sh
│   └── deploy.sh
├── python/
│   ├── analyze.py
│   └── report.py
└── javascript/
    ├── bundle.js
    └── optimize.js
```

With this layout, `analyze.py` and `report.py` sit together in `python/`, separate from the bash and JavaScript files.